**Who operates the service behind the project?**

A solutions architect named Tomás is drawing a system diagram for a logistics company. His developers plan to call Claude from the company's Google Cloud project, and he needs to label one box correctly: which company runs the API that answers those calls?

For Claude Models on Google Cloud (Anthropic managed), the label is Anthropic. The product is the Claude API, and Anthropic operates it, which is what the words "Anthropic managed" in its name indicate. The customer's route to it is a Google Cloud project. Anthropic's changelog puts it this way: "It's the Claude API, run by Anthropic and reached through your Google Cloud project."

Tomás can therefore draw two parts. The logistics company's Google Cloud project is the path by which developers reach the service, and Anthropic is the operator of the Claude API that they reach.